**What on earth are the "cognitive derivatives" that ChatAndBuild's CEO talked about?**

Christel Buchanan, CEO of the no-code AI app platform ChatAndBuild, defined them in Anthropic's case study as "financial instruments based on agent performance," and said the company was creating them. To suggest what they might look like, she invited readers to imagine "AI agent futures markets, or insurance products for cognitive assets." Those two examples were offered as possibilities to imagine. In the same remarks she said that "linguistic diversity is becoming a competitive advantage, challenging English dominance in AI."